Three things differ for anyone who set up Anthropic's Slack app for Claude Managed Agents from the old claude-cookbooks code. Setup now uses YAML definitions in `agents/slack-assistant/*.yaml` with `./agents/setup.sh` and the `ant` CLI, the webhook route became `/managed-agents/webhook`, and settings come from `.env`. On behavior, the claude-cookbooks README states, "The app behaves the same." These changes came with the move of the Slack × Claude Managed Agents example to the claude-quickstarts repository.